**Q: Before I hand over our labor and burden numbers, will Claude for Manufacturing tell me where they end up?**

It is instructed to. The plugin's `onboarding` skill tells Claude to say where the numbers go before asking for any commercial rate. They go onto the plant's private rates page in its Claude account. They never go on the setup page, and they never go on a customer quote. A plant that wants the stricter route has an alternative: it can set the `MFG_*` environment variables instead, and a rate set that way is not asked for during setup.